An operations lead at a payments company has a binder of written step-by-step routines and wonders whether any software can follow them as they are, instead of forcing her team into someone else's process.

Parcha built a service meant for that. According to Anthropic's case study, it extends the functionality of the Claude Agent SDK, an agentic framework, to any fintech standard operating procedure. The case study lists four things the system does:

- It monitors transactions across multiple dimensions.
- It evaluates counterparties, the other parties to a transaction, through complex decision trees.
- It performs in-depth analysis of businesses and individuals with bank-grade accuracy.
- It handles varying compliance requirements without rebuilding core systems.

The last item bears on her question most directly. Parcha uses the Agent SDK so that its product adapts dynamically rather than needing a separate workflow built for each customer's requirements.